Each Friday, Callum sends the leadership of his publishing house an overview of how active the company's Anthropic organization was, day by day. He has been copying figures into slides by hand, and a colleague offered to feed them from the Rust reporting service instead.

The call for that service is the analytics summaries list in the Anthropic Rust SDK, which sits in the beta namespace:

```rust
// params: SummaryListParams
client.beta().organization().analytics().summaries().list(params)
```

It sends `GET /v1/organizations/analytics/summaries`. Awaiting it returns `Page<BetaAnalyticsSingleDayActivitySummary>`, a page whose items are single-day activity summaries. That shape suits Callum's day-by-day overview. `list` is the only method on `summaries()`, and it takes a `SummaryListParams` value as its argument.